A product manager at a travel booking startup, Mei, has to draft next year's plan for her team. She doesn't yet understand how the technology that carries a live call fits with the model that does the thinking, or what her team should prepare for.

Two topics in the Anthropic and Vapi webinar "Voice and Intelligence: Building the Human Interface for Customer Experience" address this. One is how real-time voice infrastructure and frontier LLMs (large language models) like Claude combine into what the webinar page calls a "genuinely human interface." The other looks ahead: "Where voice AI goes next, and how to position your team for it."

The webinar is available on demand on claude.com, so Mei can watch the conversation between Vapi's Nikhil Gupta and Anthropic's Marius Buleandra before she writes her draft.